**Q: We're building a research agent on Claude Managed Agents, and it has to look things up online and read pages. How do I give it web access in Python?**

Use the `agent_toolset_20260401` toolset and enable `web_fetch` and `web_search` by name in its `configs` list. Pass this as the `tools` argument of `client.beta.agents.create(...)` in the Python SDK (Managed Agents is in beta):

```python
tools=[{"type": "agent_toolset_20260401",
        "default_config": {"permission_policy": {"type": "auto"}},
        "configs": [{"name": "web_fetch", "enabled": True},
                    {"name": "web_search", "enabled": True}]}]
```

Each `configs` entry names one tool and turns it on explicitly, while `default_config` sets the permission policy type to `auto`. If the agent delegates to copies of itself through a `{"type": "self"}` entry in its `multiagent` block, those copies have the same tools.